Twice a year, Idris sends a patch to an internal reporting tool that another team owns. Each time he loses an afternoon cloning it, installing the right language version and fixing a setup that has drifted since his last visit. This week the change is a three-line fix.

He can skip that ritual with a Claude Code cloud session, which runs Claude Code on cloud infrastructure. Tasks can be started on any GitHub repository he has access to, with no local clone and no development environment to set up on his machine. He chooses the reporting tool's repository and describes the fix. This makes cloud sessions useful for projects he contributes to only occasionally, and also for exploring codebases he is still learning, such as the billing service his team inherits next month.